**Q: We've set up a few Managed Agents environments over time and I've lost track. Can the Ruby gem show me what exists, and fetch one if I know its ID?**

Yes, both calls live under `client.beta.environments` in the Anthropic Ruby SDK. An environment is the configuration, such as its cloud type and networking settings, that a session points to through `environment_id`.

```ruby
# List environments
environments = client.beta.environments.list

# Fetch a specific one
env = client.beta.environments.retrieve(environment.id)
```

Use `list`, called here with no arguments, to survey your environments. Reach for `retrieve` when you already hold an ID, which begins with `env_`, and want that single environment. In the snippet, `environment` is an object returned earlier by `client.beta.environments.create`.